# `Claude Code couldn't read <path>, which another account owns`

Claude Code shows this message when the file at `<path>` belongs to a different account and it couldn't read the file. The message also gives a second location, printed after the words `It moved the file to`. Use `sudo` to read the file at that second path. Copy out whatever you need promptly, because the retention sweep deletes the file, and the copying has to happen before it does.